**Sonatype Guide: dependency intelligence inside Claude Code**

Sonatype Guide is a plugin in the Claude marketplace. Its purpose is dependency security analysis, and it does this by linking Claude Code to Sonatype's software supply chain intelligence platform. The link is made through MCP, the protocol that lets Claude Code call an outside server for tools and data.

The server on the other end is hosted by Sonatype. Through it the plugin reaches Sonatype's component database, which the listing describes as comprehensive. A component here is an open-source package that a project might depend on, such as an npm package listed in a `package.json` file.

With that connection in place, a developer can do three kinds of work. The first is scanning a project's dependencies for known vulnerabilities. The second is asking for a secure version recommendation, for a case where a library in use needs to move to a safer release. The third is evaluating an open-source component against security, licensing and quality metrics. All three happen without the developer leaving their editor.

Access to Sonatype's hosted server is authenticated. The plugin uses an API token from guide.sonatype.com, and that token is supplied through the `SONATYPE_GUIDE_TOKEN` environment variable.